**Q: Zoom Phone emergency addresses: which OAuth scopes for list, get, add, edit, remove?**

Five granular scopes cover the Emergency Addresses endpoints, one per operation. Listing addresses takes `phone:read:list_emergency_addresses`, and fetching the details of one address takes `phone:read:emergency_address`. Adding an address uses `phone:write:emergency_address`, updating one uses `phone:update:emergency_address`, and deleting one uses `phone:delete:emergency_address`. Each of these names is completed with either `:admin` or `:master`, as in `phone:update:emergency_address:admin`. The list scope is the only one with the `list_` prefix and the plural `addresses`. This mapping appears in the granular OAuth scopes reference of the Zoom plugin's oauth skill in anthropics/knowledge-work-plugins.